**Q: Typical reasons deals go one way or the other, per the competitive-brief skill?**

Anthropic's product-management plugin includes a competitive-brief skill that names six common win/loss patterns:

- **Feature gap**: a competitor has a specific capability that you lack, and it is a dealbreaker.
- **Integration advantage**: a competitor integrates with tools the buyer already uses.
- **Pricing structure**: a different pricing model, such as per-seat vs usage-based, sometimes fits better, and it is not always the cheaper one.
- **Incumbent advantage**: the buyer keeps what they have because the switching cost is too high.
- **Sales execution**: a better demo, faster response or more relevant case studies.
- **Brand/trust**: the buyer picks the safer or better-known option.